A training center runs a room of shared computers, and its administrator, Rosa, wants Claude Desktop to come up configured without anyone completing a browser login for settings. Every machine gets the same setup.

The request-headers mode for a bootstrap server fits. A bootstrap server is the HTTPS endpoint that returns Claude Desktop's configuration, and in this mode it authenticates the device or a service account rather than the user. The credential can be a static `Authorization: Basic …` or API-key header, or a short-lived token that a script on the device fetches from a secrets manager. Rosa sets `bootstrapUrl` together with `bootstrapHeaders`, `bootstrapHeadersHelper`, or both. There is no browser step and no per-user sign-in, so the response cannot vary by signed-in user unless her headers identify one.